A city library system budgets staff time to move two assistants to Claude Fable 5.2: a catalog helper on Claude Opus 4.1 and a loan-reminder writer on Claude Opus 4.8. The manager assumes equal effort, but the older model needs far more preparation.

Extra migration steps for Claude Fable 5.2 come in four stacked groups, and every group that includes the current model applies:

- Claude Opus 4.7 or earlier, such as removing context-window beta headers.
- Claude Opus 4.6 or earlier, such as removing `temperature`, `top_p` and `top_k`.
- Claude Opus 4.5 or earlier, such as replacing assistant prefills.
- Claude Opus 4.1 or earlier, such as upgrading tool versions.

The catalog helper falls into all four groups. The reminder writer falls into none. Both still work through the changes from Claude Opus 4.8 and the Claude Opus 5 migration checklist.